**Dates, fixed integer sets and optional parameters for Claude tools**

A hotel search may need a check-in date and accept one to four guests, with the guest count optional. Strict tool use in the Claude API, enabled by `"strict": True`, supports all three needs in the tool's schema. The date uses `"format": "date"` on a string, the permitted integers go in `enum`, and `guests` is omitted from `required`. In Python:

```python
{
    "name": "search_hotels",
    "strict": True,
    "input_schema": {
        "type": "object",
        "properties": {
            "city": {"type": "string"},
            "check_in": {"type": "string", "format": "date"},
            "guests": {"type": "integer", "enum": [1, 2, 3, 4]},
        },
        "required": ["city", "check_in"],
        "additionalProperties": False,
    },
}
```